An identifier such as `us.anthropic.claude-sonnet-5` is an Amazon Bedrock inference-profile ID, and this is the form in which an administrator names a model for Claude Desktop on 3P (third-party inference) with Amazon Bedrock. Deployments that authenticate with a bearer token or with a credential helper (an executable that prints a bearer token) may skip naming models. When IDs are supplied in the in-app configuration window, each one becomes a **Model list** entry under **Models**.